**File types the Claude Console takes for an MCP tunnel CA**

A `.pem`, `.crt` or `.cer` file can be uploaded as the CA for a Claude Platform MCP tunnel (research preview), so the `data/ca.crt` from the manual Docker Compose flow goes in as it is through **Choose file**. If uploading is inconvenient, paste the output of `cat data/ca.crt`. Both options sit behind **Add certificate** in the **Certificates** area of the tunnel detail page. Success is visible beside the tunnel's name, where the **Needs certificate** badge disappears.